**Why a Claude API 429 can appear below your rate limits**

Traffic that climbs sharply can be rejected by the Claude API although it stays under the organization's rate limits, an effect of ramp limits. The status in that case is 429, whose error type is `rate_limit_error`. Spending can lead to the same response, either through the usage tier's monthly cap or through a limit on the Claude Code workspace. Hitting an actual rate limit also returns it.